`parsed_output` is the attribute to read after a structured outputs call in the Anthropic Python SDK. Structured outputs make Claude's reply follow a supplied JSON schema. When `client.messages.parse` is given a Pydantic class through `output_format`, the object that it returns exposes the structured result on this attribute.

```python
from pydantic import BaseModel

client = Anthropic()


class Payload(BaseModel):
    message: str


response = client.messages.parse(
    model="claude-opus-5-6",
    max_tokens=1024,
    output_format=Payload,
    messages=[{"role": "user", "content": "Write a message saying an email is invalid."}],
)

print(response.parsed_output)
```